**How do I know the agent kicked off a workflow, and what it plans to do?**

*I'd love a progress view for our contract-review agent on Claude Managed Agents.*

Watch for `workflow_run.created`. In Claude Managed Agents (beta), it means the agent started a workflow run, an execution of a program it wrote to run many agents. The event has `workflow_run_id`, the run's `name` and `description`, and `phases`, the named stages the workflow declares:

```json
{
  "type": "workflow_run.created",
  "id": "sevt_01abc...",
  "workflow_run_id": "wrun_01J8XkN5uT3vHpLqRfWdY2",
  "name": "Find change-of-control clauses",
  "description": "Reads each contract and lists those that have the clause.",
  "phases": [
    {
      "id": "wrph_01Kd3a1f3",
      "name": "Read the contracts",
      "description": "Reads each contract for the clause."
    },
    { "id": "wrph_01Kd3b7c9", "name": "Reconcile the findings", "description": null }
  ],
  "processed_at": "2026-10-09T14:01:45Z"
}
```

Each phase has an `id`, `name`, and `description`. Track the run as open, display its `name`, and show progress against `phases`.